**Q: I've been assuming serious production use of Claude Managed Agents means hosting the sandbox ourselves. True?**

Not by itself. An environment is either `cloud`, where Anthropic provisions a sandboxed container per session, or `self_hosted`, where your own worker executes the agent's tools. Three signals point to `self_hosted`:

1. Tools must run on your own infrastructure.
2. Secrets can't leave that infrastructure.
3. The job needs binaries or data that the cloud container won't have.

If none of them describes your job, use `cloud`. If one does and you're on Claude Platform on AWS, plan for two differences: the worker authenticates with IAM instead of an environment key, and sessions there can't attach memory stores.